**Self-check: true or false on GitHub repositories in Claude Managed Agents (beta)**

A `github_repository` resource mounts a GitHub repository into a Managed Agents session's sandbox. Judge each statement, then read the answer.

1. *"The resource is rejected unless it includes a token."*
False. Only `type`, set to `"github_repository"`, and `url` are required. `authorization_token`, `mount_path` and `checkout` may all be omitted. A private repository, however, will fail to clone without a token once the session exists.

2. *"`https://github.com/org/repo.git` is a valid `url`."*
False. The accepted form is `https://github.com/<owner>/<repo>` over HTTPS, with no `.git` suffix. Anything else, SSH URLs included, produces an `invalid_request_error`.

3. *"I can recover a token by reading it back from the API."*
False. The `authorization_token` is never echoed in API responses. Its job is to clone the repository and push to it.

4. *"A token with only `public_repo` is enough to create pull requests."*
False. Creating pull requests needs the `repo` scope, as does cloning a private repository. `public_repo` appears as an option only for reading or creating issues, where private repositories need `repo`.

5. *"A token with wide access to my account is the safest choice, since nothing will be blocked."*
False. Use a fine-grained personal access token holding the minimum permissions required, and avoid broadly scoped ones.

6. *"Mounting a repository can give the agent skills."*
True. Skills kept in the `.claude/skills` directory at the repository root are loaded with the mount.

7. *"A skill committed mid-session becomes available in that session."*
False. Discovery happens once for each session, based on the state checked out when the session starts.